**Delete Bundle Credential (Claude Tag, beta Organization API)**

Delete Bundle Credential removes a credential from a Claude Tag Bundle, together with the access to hosts that the credential gave. It is part of Anthropic's beta Organization API.

```
DELETE /v1/organizations/claude_tag/bundles/{bundle_id}/credentials/{credential_id}
```

Claude Tag stops sending the credential within about a minute. The deletion cannot be undone, and it does not revoke the secret at the service the credential was for.